A secret stored in a plugin or skill file can end up on the remote machine of a Claude Desktop SSH session, so leave it out unless you trust that machine with it. The files travel unchanged because Desktop, when running Claude Code remotely, copies most enabled user-scope plugins plus most of your Claude account's plugins and skills. The copy covers most of them but not all, and to see which plugins Desktop left out, look at the list that the session shows.